The operations lead of a small DAO wants a recurring fix for one wallet's USDC mismatch. She asks what the arrangement will be called, whether she can rename it, and how long it lasts if she picks no end.

In the TRES Finance plugin for Claude Code, the `tres-recon-gaps` skill creates this as an auto gap-fill rule through the `createReconciliationGapFillRule` mutation. The skill pre-fills the rule name in the form `Auto gap-fill · <asset> · <wallet>`, and the name is user-editable, so she can replace it with her own wording.

The rule's `endDate` defaults to 2 years from today. Both `startDate` and `endDate` are passed as ISO date strings, such as `"2026-04-07"`. To identify the token, the skill sends `asset.key` from the gap row as the rule's `assetId`.